A file location written by a model can lead outside the project directory in several ways: `..` segments, symlinks, an absolute path pointing elsewhere, or encoded traversal like `%2e%2e%2f`. The defense is to fix one project root, canonicalize the location using built-in path utilities ahead of each command, and refuse anything that lands outside. Python code can call `pathlib.Path.resolve()` and then test `.is_relative_to(root)`. Calling `open()`, `writeFile` or `unlink` on the unchecked string is never acceptable. These rules govern the `path` input of the Claude API's text editor tool, `text_editor_20250728`.